Before Claude can compare two preclinical studies from a lab's own records, it needs a way to reach those records. That access comes from linking Claude to the research data management system where the team keeps its experiments, whether that is Benchling or another platform. Setting up this link is the required step that enables Claude's preclinical study analysis workflow, and for Benchling users it is done with the Benchling connector.